When an outage hits a parking-payment app, the on-call engineer sits waiting for a Claude agent to propose a fix, and every minute matters. A colleague suggests having the agent ask a frontier model for second opinions.

In this advisor setup on Claude Platform, the executor model does the task and consults an advisor model. The added latency is the consultations themselves: about one or two extra frontier-model calls per task, each on the task's critical path.

Anthropic's internal agentic-coding benchmark gives the counts. A Claude Opus 5.5 executor with a Claude Fable 5.1 advisor requested 1.39 consultations per attempt and received 1.35. The August 2026 pairing, with a Claude Opus 5 executor, averaged about two. The team's response-time estimate should include one or two more frontier-model calls per incident fix.